**Worked example: reading tool events from their permission fields**

In Claude Managed Agents (beta), the events `agent.tool_use`, `agent.mcp_tool_use` and `agent.custom_tool_use` report a permission check. `evaluated_permission` gives the outcome (`"allow"`, `"ask"` or `"deny"`), and `evaluation.type` names the policy that produced it. Five cases follow.

**Event A** is a `bash` call with input `rm -rf /workspace/reports`, outcome `"deny"`, `evaluation.type` of `"auto"` and `reason_code` `high_risk`. The server evaluated this call as high-risk and refused it.

**Event B** is another `bash` call in the same session, with outcome `"ask"` and this evaluation:

```json
{"type": "auto", "evaluated_permission": {"type": "ask", "reason_code": "indeterminate"}}
```

The server reached no determination and paused the call for approval. A and B don't conflict. Under `auto` the server assesses each call before it runs, weighing context such as the tool, the input, the agent's previous calls and what you asked for, so one tool can get different outcomes. Had B been `deny` with `indeterminate`, the call would have been refused without a determination, for example because the organization was out of credits or at a spend limit.

**Event C** has outcome `"ask"` and `{"type": "always_ask"}`. The fixed policy paused it. Its counterpart, `{"type": "always_allow"}`, accompanies `"allow"`.

**Event D** is an old record with outcome `"allow"` and no `evaluation`. It predates that field, so interpret it as `always_allow`. An old `"ask"` record would be interpreted as `always_ask`.

**Event E** is an `agent.custom_tool_use` event on Amazon Bedrock with no `evaluated_permission`. That is expected when none of the agent's custom tools sets a `permission_policy`, since on that platform the field is present on these events only if one of them does.